To demonstrate value quickly while building expertise, Anthropic has enterprises run carefully selected pilots. This work sits in the middle of Anthropic's three-step approach to enterprise AI transformation, after the foundation is laid and before successful pilots are scaled. In the Enterprise AI Transformation Guide, the second step carries the name "Launch a pilot."